**The response from adding a certificate to my Claude API tunnel has both `id` and `tunnel_id`. I figured `id` was just the tunnel's ID repeated. Is it?**

They name different things. In the `BetaTunnelCertificate` object that the Tunnels API returns for a CA certificate attached to a tunnel, `id` is the unique identifier of the certificate, and it is prefixed with `tcrt_`. The `tunnel_id` field holds the ID of the tunnel that the certificate is registered against, and tunnel IDs have the form `tnl_...`. The prefix therefore tells you which kind of ID you are holding. The Tunnels API is in research preview, needs the `anthropic-beta: mcp-tunnels-2026-06-22` header, and may change without a deprecation period.